**My job collects lots of table rows from the web, each needing several search hops. Everyone tells me that calls for multiple agents. Is there a simpler option?**

Try lowering effort on one model first. Anthropic tested this kind of work on DeepWideSearch, whose 220 questions span 15 domains and combine many-row collection with multi-hop retrieval, using 3 runs per configuration. Claude Fable 5 at `low` effort, the setting that trades intelligence for cost, matched an orchestrator that delegated to a Claude Sonnet 5 worker, and it cost 29% less. It was also faster than Fable 5 at its default effort, taking 4.5 minutes per problem compared with 7.9 minutes.